Some answers in a beekeeping association's member chat rely on newsletters fetched in advance, while others rely on a hive-disease lookup that Claude calls mid-conversation. The maintainer was about to write two separate attribution routines, one per path.

One is enough when both paths use `search_result` blocks on the Claude Messages API. These blocks package a passage with its `source` and `title`. Whether a block arrives in a tool result or directly in a user message, a supported model such as `claude-opus-5-6` automatically adds citations to its response when it uses information from it. No special prompting is needed.

The condition is that citations are enabled. They default to off, so every block needs `"citations": {"enabled": true}`, with the same setting across the request. A prompt that asks for only JSON might yield few or no citations. In Managed Agents, `agent.message` events don't include citations.